Ben, a contractor automating reports for a travel firm, has been printing a Google access token and pasting it into his command each time he checks the firm's agent credential store. He wants the command to fetch the token itself.

Anthropic's Google Cloud (Anthropic managed) example for the beta Retrieve a Vault endpoint does that with shell substitution. It runs `gcloud auth application-default print-access-token` inside the `Authorization` header and sends the output as a bearer token. A vault is where Claude Managed Agents stores credentials for use during sessions.

```bash
curl https://claude.googleapis.com/v1/projects/$ANTHROPIC_GOOGLE_CLOUD_PROJECT/locations/global/workspaces/$ANTHROPIC_GOOGLE_CLOUD_WORKSPACE_ID/invoke/v1/vaults/$VAULT_ID \
    -H 'anthropic-version: 2026-10-21' \
    -H 'anthropic-beta: managed-agents-2026-04-01' \
    -H "Authorization: Bearer $(gcloud auth application-default print-access-token)"
```

The version header `2026-10-21` and the beta header `managed-agents-2026-04-01` accompany the token, and Ben keeps the double quotes so that the shell runs the `gcloud` command.